**We need to set up approval templates in wflow.com and have nothing yet. Can Claude's Wflow plugin help from a blank start, or does it only edit existing ones?**

It can start from nothing. The relevant skill in the Wflow plugin is `approval-paths`; an approval path is the same thing as an approval template in wflow.com. The skill has four branches, and the first, branch A, is a guided design from scratch that ends in an Excel file of paths.

Beyond designing, `approval-paths` can review, export, bulk-edit, create and copy approval paths. It does this work in wflow.com through the wflow MCP, so the wflow MCP server that the plugin requires has to be available.